Someone looking for a task to contribute can begin with the issues labeled 'help wanted'. That label is one of seven default GitHub issue labels, the others being enhancement, bug, duplicate, invalid, question and wontfix. Both the use of this default set and the recommendation to start with 'help wanted' issues are stated in the contributing guidelines for Anthropic's Prompt Engineering Interactive Tutorial, Bedrock edition.